# Keeping Platform Support as Data: A Python Lookup for Threshold Compaction

An application that deploys Claude to several clouds can store model support in one module and check it at startup. This example does that in plain Python for threshold compaction, the beta feature in which the API summarizes older context during an ordinary request once input tokens reach a threshold. It covers the Messages API on three offerings and uses display names, not model IDs.

```python
ON_ALL_THREE = {
    "Claude Opus 5.5", "Claude Opus 5", "Claude Opus 4.8",
    "Claude Sonnet 5.6", "Claude Sonnet 5.5", "Claude Sonnet 5",
    "Claude Haiku 5.5",
}

NOT_ON_AZURE_HOSTED = {
    "Claude Fable 5.2", "Claude Fable 5.1", "Claude Fable 5",
    "Claude Mythos 5.2", "Claude Mythos 5.1", "Claude Mythos 5",
    "Claude Opus 5.6", "Claude Opus 4.7", "Claude Opus 4.6",
    "Claude Sonnet 4.6",
}

FULL_LIST = ON_ALL_THREE | NOT_ON_AZURE_HOSTED

SUPPORT = {
    "Claude Models on Google Cloud (Google managed)": FULL_LIST,
    "Microsoft Foundry (hosted on Anthropic)": FULL_LIST,
    "Microsoft Foundry (hosted on Azure)": ON_ALL_THREE,
}

assert len(SUPPORT["Microsoft Foundry (hosted on Anthropic)"]) == 17
assert len(SUPPORT["Microsoft Foundry (hosted on Azure)"]) == 7
```

Microsoft Foundry needs two keys. A single "Foundry" entry would be wrong for one of its hosting variants, because the variant hosted on Anthropic lists 17 models and the one hosted on Azure lists 7.

`ON_ALL_THREE` serves two purposes. It holds the models that every one of the three offerings supports, and it is also the entire list for Azure-hosted Foundry.

`FULL_LIST` is assigned twice because the Google-managed Google Cloud offering and Anthropic-hosted Foundry carry identical lists. The ten names in `NOT_ON_AZURE_HOSTED` are what those two offerings have beyond the Azure-hosted variant: three Fable models, three Mythos models, three Opus models and one Sonnet model.

Every entry describes beta support through the Messages API.